Resume first, change tools second: that is the required order when a Claude `assistant` turn ends in a server tool result and is therefore paused. An application can slip written guidance in at that spot, because the Messages API takes `text` blocks in a `system` message right after the pause. Adding or withdrawing a tool has to wait for the following `system` message, once the turn has been resumed. The limit belongs to mid-conversation tool changes, the beta feature for select models built on `tool_addition` and `tool_removal` blocks.